# The Session Join Pattern in the Zoom Plugin's React Native Skill

The Zoom plugin is a partner-built Claude plugin in the anthropics/knowledge-work-plugins GitHub repository. It is meant for planning, building and debugging Zoom integrations. Its Video SDK skill includes material for React Native apps, and one example there describes how an app joins a Video SDK session.

The pattern is a sequence of four steps, divided between a backend and the app.

1. The backend signs a Video SDK JWT. A JWT (JSON Web Token) is a signed token.
2. The app builds the join config, the object that holds the settings for the session.
3. The app calls `joinSession`.
4. Event callbacks drive the state of the UI from then on.

Signing the token is the backend's job in this pattern, while the app assembles the config and makes the call. The two sides meet in a single field: the app takes the JWT that the backend signed and passes it as `token` in the config given to `zoom.joinSession`.

In its minimal form, the call is awaited and receives one object with six keys: `sessionName`, `token`, `userName`, `audioOptions`, `videoOptions` and `sessionIdleTimeoutMins`.

```ts
await zoom.joinSession({
  sessionName: 'my-session',
  token: '<VIDEO_SDK_JWT>',
  userName: 'Mobile User',
  audioOptions: { connect: true, mute: false },
  videoOptions: { localVideoOn: true },
  sessionIdleTimeoutMins: 40,
});
```

The string `'<VIDEO_SDK_JWT>'` is a placeholder that marks where the backend-signed token goes. This one statement covers steps two and three, since the object literal is the join config and the surrounding call is `joinSession`.